**Decision guide: quiet customers and win-backs in the review-reputation example**

The review-reputation skill belongs to the small-business plugin in Anthropic's knowledge-work-plugins repository. Its example report, written for the sample business Okonkwo Mechanical, makes three decisions about customers who have stopped booking.

**Who counts as quiet?** Each customer is measured against their own rhythm, meaning their median gap between jobs. Annual customers therefore stay off the list. The table is ranked by lifetime spend:

| Customer | Normal | Current gap | Lifetime | Note |
|---|---|---|---|---|
| Dana R. | 3 months | 7 months | USD 9,140 | Left the Jul 12 one-star |
| M. Alvarez | 6 weeks | 5 months | USD 4,300 | Last job was a reschedule |
| Bellhaven Apts | 4 months | 9 months | USD 3,880 | No complaint on file |

**Who comes first?** A customer who told the business what was wrong and then stopped buying goes to the top regardless of value. The report applies this to Dana and calls that pairing "the clearest churn signal in the data."

**What form does the outreach take?** The owner chooses, and the skill asks him before it drafts anything:

```
What's on the table for a win-back?

  Something like a discount or a free check-up
  A straight personal note with no offer
  A call from you
```

When the customer has spent heavily and has just left a one-star review, as Dana has, the example suggests the call over an email, since "an email reads as a mailing list."

Ray Okonkwo, the owner, picks the call for Dana and a note for the other two, and he authorizes a free fall check-up for Bellhaven. Drafting waits for his go-ahead, and each message needs his approval before it is sent.